The volunteer who maintains a sports club's sign-up website, Dario, has a backlog: blank registrations keep arriving, there are no tests, and the README is out of date. Claude Code in the terminal handles these from descriptions written in natural language. For a new feature he can type:

```text
add input validation to the user registration form
```

For a defect he describes the symptom, as in "there's a bug where users can submit empty forms - fix it". Claude Code also refactors code, writes unit tests, updates documentation and reviews work. Dario can ask it to "update the README with installation instructions" and, once his edits are done, to "review my changes and suggest improvements". Requests work well when phrased as they would be for a helpful colleague, stating what he wants to achieve.